**Q: I heard Vertex support in Anthropic's Python SDK is a private beta. Is that so, and can I pass my own credentials to the client?**

That information is from early 2024. Vertex support in the Anthropic Python SDK left private beta in version 0.21.0, released on 2024-03-19. Passing credentials became possible in version 0.30.0 (2024-06-26), which added a credentials argument to the Vertex client. Shortly after, version 0.31.0 (2024-07-10) gave the Vertex client `copy` and `with_options`. With 0.31.0 or later you have all three changes: Vertex outside private beta, the credentials argument, and the two client methods.